If every Claude API request that specifies `claude-3-haiku-20240307` comes back as an error, the cause is a model retirement that took effect on April 20, 2026. No request to that ID succeeds any longer, and Anthropic recommends moving to Claude Haiku 4.5. The retired model behind the ID is Claude Haiku 3.